An application that needs to learn about session state changes in the Claude Managed Agents beta does not have to ask the API repeatedly. It can expose an endpoint, register that endpoint in the Console, and be notified. Incoming deliveries get an HMAC check, and since they hold only a thin payload, the application makes a fetch to obtain the full information. This push mechanism is the Managed Agents webhooks feature.